Escalation means something different for a clinic, a solo lawyer and an in-house team. A clinic sends a matter to a supervising attorney, a solo practitioner consults outside counsel, and in-house counsel has routing to the general counsel (GC) to describe. Anthropic's product-legal plugin (repository anthropics/claude-for-legal) captures the difference in one escalation matrix shared by all of its skills, and the input that shapes the matrix is the practice-setting answer collected by the `cold-start-interview` skill.